**Q: My stream handler reads `user_message_uuid` once, since it shows up on exactly one reply frame per turn. After upgrading the Claude Agent SDK for TypeScript I'm seeing it more than once within a turn. Is that a bug?**

No, the once-per-turn rule is outdated. `user_message_uuid` links a reply to the user message it answers, and version 0.3.265 of the Claude Agent SDK for TypeScript changed where it is set. It now appears on the first reply after each change of the message a turn is answering, instead of on a single reply frame per turn. A turn that moves from answering one message to answering another therefore stamps the field again. Update your handler to keep checking replies for the field rather than stopping at the first occurrence.